Whether a jurisdiction follows contributory or comparative negligence changes how a claim chart functions on the defense side, and in some jurisdictions emotional distress damages cannot be recovered without physical injury. Those two warnings qualify a baseline list that counts causation twice, once as actual cause (cause in fact) and once as proximate cause (legal cause), along with duty of care, breach of duty, and damages. Drawn from Restatement (Second) of Torts §§ 281, 328A and CACI 400, the list is the negligence template in the claim-chart skill of Anthropic's claude-for-legal repository.